`$runner->pushMessages` in Anthropic's PHP SDK accepts two arrays when you take over a turn of the Claude API tool runner (beta): the assistant message Claude just produced and a user message with your tool results. The take-over keeps the function from running provided `$toolResults` has a `tool_result` for every call. If the first array is all you push, the tools still execute.

```php
$runner->pushMessages(
    ['role' => 'assistant', 'content' => $message->content],
    ['role' => 'user', 'content' => $toolResults]
);
```